**We've got a Zoom Meeting SDK bot that joins our customers' meetings, which are hosted on their Zoom accounts, not ours. Someone mentioned a rule change in 2026. Does it affect us, and when?**

It applies to your case. The Windows Meeting SDK reference in the partner-built Zoom plugin (anthropics/knowledge-work-plugins) carries this warning under its 2026 authentication update: "Beginning **March 2, 2026**, apps joining meetings outside their account must be authorized." The condition is that the meeting lies outside the app's own account, which describes a bot joining customers' meetings. The reference lists three token options for authorization, and it recommends the App Privilege Token (OBF), passed as `app_privilege_token`, for bots.